**"OEE N/A" on the floor view**

"OEE N/A" is a floor view label defined by the floor layout contract in the claude-for-manufacturing plugin. The `daily-production-report` skill applies it to a machine whose row in the figures block is present but whose OEE (overall equipment effectiveness) is missing. The machine is drawn in grey, its availability is shown, and the reason is listed. A machine with no figures-block row at all is a different case and gets the label "No data".